Claude Code is the tool on which Sendbird's AI/ML team built its internal tooling for Delight.ai's customer support agents. Software engineer Clara Park said: "We've essentially built our whole debugging and regression testing workflow on Claude Code. It lets us test agents at scale and catch issues before they reach customers, which we couldn't really do before." Anthropic's case study on Delight.ai reports that every customer deployment is regression-tested through internal tooling built with Claude Code.